A greeting-card company keeps a row in its own database for each verse-writing job on Claude Managed Agents. The row needs refreshing when a draft gets graded or the job is renamed, and removing when the job is erased. A nightly sweep does this today, hours late.

Three session webhook types cover those moments. `session.outcome_evaluation_ended` reports that the outcome grader finished one iteration, so it does not by itself mean grading is over. `session.updated` reports changed session properties, namely name or configuration. `session.deleted` reports permanent deletion, which leaves no object to fetch, so the event itself is final.

```python
# Python SDK; event comes from client.beta.webhooks.unwrap()
data = event.data
match data.type:
    case "session.outcome_evaluation_ended" | "session.updated":
        refresh_row(client.beta.sessions.retrieve(data.session_id))
    case "session.deleted":
        drop_row(data.session_id)  # no fetch
```

`refresh_row` and `drop_row` are your own functions.